# Five mistaken beliefs about the MCP connector

The MCP connector is the beta feature of the Messages API that connects Claude to remote Model Context Protocol (MCP) servers. These assumptions about it lead to bugs.

**"Any supported model returns tool images once the header is right."** Images are always left out on Claude Mythos Preview and on Claude 4.7 or earlier models. They are also always left out on a Microsoft Foundry deployment hosted on Azure, when the tool reports an error, and when the request doesn't send `mcp-client-2026-11-21`.

**"The image header only matters on the turn that draws the chart."** It matters on every later turn too. Once an `mcp_tool_result` block in the history holds an image, a request with any other `mcp-client` header returns a 400 error. The follow-up sends the assistant message back unchanged under `mcp-client-2026-11-21`.

**"Images from earlier turns are exempt from limits."** Tool images sent back in a conversation count toward the image limits of the request that carries them.

**"The connector logs in to the server for me."** For a server that requires OAuth, the connector takes an access token in the `authorization_token` parameter of the server definition. Completing the OAuth flow before calling the API is the developer's job, and so is refreshing the token when needed.

**"Tool descriptions are only documentation for people."** With many MCP tools attached to a request, for example one sent to `claude-opus-5-6`, Claude chooses among them by name and description. Clear, specific descriptions make that choice more accurate.